Among the core keys for Rivet-based Zoom integrations, one value is generated by the developer instead of being copied from the Zoom App Marketplace. It is the signing secret for the state store, required only with User OAuth, and the Zoom plugin for Claude advises keeping it in a secret manager. The plugin's Rivet SDK reference names this `.env` key `RIVET_STATE_STORE_SECRET` and shows it with the sample text `replace-me`:

```env
RIVET_STATE_STORE_SECRET="replace-me"
```